**Q: As I understand it, the Guardz plugin for Claude is purely an incident lookup. Correct?**

No, incidents are only part of what it covers. The Guardz plugin, which is listed in the Claude marketplace and brings clients' Guardz security data into Claude, lets you review security posture, search and investigate both incidents and issues, and explore enrolled devices and affected users. These activities work across your client portfolio, meaning the whole set of clients whose Guardz data you handle. Devices, users and overall posture are therefore in scope alongside incident search and investigation.